**Should I wait for `session.status_idle` to find pending tool calls?**

*My loop waits for the session to go idle, reads `stop_reason.event_ids`, and then sends confirmations and custom tool results. Is that dependable with Managed Agents on Amazon Bedrock?*

It isn't. In the beta sessions API on Amazon Bedrock, the `stop_reason.event_ids` field of a `session.status_idle` event can list the id of a tool use event that needs an answer, but the idle event may arrive much later or not at all.

The id is available from the tool use event itself. A `user.tool_confirmation` uses the id of the `agent.tool_use`, `agent.mcp_tool_use` or `agent.custom_tool_use` event whose `evaluated_permission` is `ask`. A `user.custom_tool_result` uses the id of its `agent.custom_tool_use` event.